**Q: A coworker told me that when Claude came to Microsoft 365 Copilot, it replaced the models that were already there. Is that what happened?**

No. The September 24, 2025 announcement described Claude as an added choice. Enterprise customers could pick Claude Sonnet 4 and Claude Opus 4.1 alongside the existing model options in Microsoft 365 Copilot. The availability began in two places: Microsoft's Researcher agent, a reasoning agent for multistep research, and Copilot Studio, the tool for creating and customizing agents. Anthropic said this gave organizations greater flexibility to select the right AI for their specific business needs.